When writing prompts for the Claude API, a developer may have two separate questions: how to prompt Claude in general, and what to do differently for a specific Claude model. Anthropic addresses both kinds of question in the same place. The guide to consult is called Prompting best practices, and its coverage spans general guidance as well as guidance specific to individual models.